**Changing a memory that is already in a memory store**

To modify a stored memory through the Claude API, you need two identifiers: the ID of the memory store that contains it, which begins with `memstore_`, and the ID of the memory itself, which begins with `mem_`. Place the first after `/v1/memory_stores/` and the second after `/memories/`, then send a POST request:

```
POST /v1/memory_stores/{memory_store_id}/memories/{memory_id}
```

This operation belongs to the beta memory stores API and is called Update a Memory. Its path parameters are named `memory_store_id` and `memory_id`.